**Why a delegated task in Claude Code doesn't block the conversation**

On an unconfigured Claude Code setup, you can keep working after Claude hands a task from the main conversation to a subagent, because that subagent begins as a background subagent. Two cases fall outside the rule. One is the subagent named `web-fetch`. The other is a skill that sets `context: fork`, which is governed by the separate rules for running skills in a subagent regardless of the fork mode setting.